**Q: We're moving our Claude Desktop fleet to the Enterprise Admin Console. Will people's scheduled tasks keep their model and their on/off state?**

The on/off state carries over, but the model choice doesn't. When automatic import (the **Automatically import earlier third-party sessions** switch) migrates a user's scheduled tasks into your admin console organization, every task arrives set to **Default model**. Each task stays on or off as it was before the move.

One exception affects the on/off state. If the user had already made a scheduled task in your organization, their earlier tasks in the same tab, Claude or Code, can arrive turned off instead. Tasks that arrive turned on run on the inference provider that the console gives the user, at their next scheduled time.